**Asking an agent a question and catching its reply from the first fragment**

A connection opened after a model request has started receives no deltas for that in-flight event, and missed deltas cannot be re-requested. A Python client for Claude Managed Agents (beta) therefore listens before it speaks: it enters `client.beta.sessions.events.stream` with previews enabled, then calls `client.beta.sessions.events.send` within the same block. The full loop branches on `event_start`, `event_delta`, `agent.message`, `span.model_request_end`, and `session.status_idle`; two branches appear here.

```python
with client.beta.sessions.events.stream(
    session.id, event_deltas=["agent.message"]
) as stream:
    client.beta.sessions.events.send(
        session.id,
        events=[
            {
                "type": "user.message",
                "content": [{"type": "text", "text": "List the open tasks."}],
            }
        ],
    )
    for event in stream:
        match event.type:
            case "event_delta":
                print(event.delta.content.text, end="")
            case "session.status_idle":
                break
```